**How to apply the four practices from "How Anthropic secures its agents"**

Anthropic's page for its webinar "How Anthropic secures its agents" lists four sets of practices for teams that run AI agents. Each has a heading and a short list of actions.

**Contain the blast radius.** The blast radius is the extent of what an agent could affect if something went wrong. Run the agent in a sandbox, which is an isolated environment. Apply an egress allowlist, a list of the outside destinations that the agent is permitted to reach. Give each agent a single-purpose identity. Anthropic's stated aim for these three controls is to limit what an agent can do, "whatever it's told."

**Review at agent speed.** Sort code into tiers by risk. Run review agents that are narrow in scope and independent. Save human review for what matters most.

**Earn trust in automation.** Pilot each new reviewer in shadow mode, meaning that it runs alongside the existing process before it is relied on. Red-team it by deliberately trying to make it fail. Sample its approvals.

**See what your agents do.** Send every agent action to your SIEM, the security information and event management system that collects security events. Treat unusual behavior by an agent as insider risk.